**Q: Our team spun up a new GitHub repo, and I'd love for Claude to work with it in our Slack channel. I manage the channel in Claude Tag. Do I have to bug an Owner?**

That depends on your GitHub permissions. A Claude Tag channel manager, an Enterprise plan role for setting up Claude in specific channels, can add repositories beyond the ones the organization's bundles already grant the channel. Bundles are the access packages that carry credentials, domain entries, repository grants, and plugins.

The limit is that you can add only repositories your own GitHub account is an admin of. If you're an admin of the new repo, add it from the repository card on the **Tools and access** tab of the channel's Configure page. If you aren't, you can't add it yourself.